The egress proxy and the NetworkPolicy work as a pair in the Kubernetes tier of the Claude Agent SDK hosting cookbook. The NetworkPolicy, a Kubernetes rule set for pod traffic, blocks all outbound traffic from agent pods with two exceptions: the egress proxy on port 443 and DNS on port 53. An attempt to reach the internet, other services or other namespaces is dropped at the network level. The pair exists because agents run arbitrary code.